`CLAUDE_CODE_DISABLE_ADVISOR_TOOL=1` removes the advisor tool entry from requests on Claude Code v2.1.275. In a gradual rollout on that version, requests carried the entry, a declaration with no conversation content, even with the advisor off. The Anthropic API accepts it, but an LLM gateway or upstream that validates tool types returns a `400` on every request, such as `Input tag 'advisor_20260301'`. Gateways that forward request body fields unchanged are unaffected. The other fix is v2.1.276 or later, which omits the entry behind an `ANTHROPIC_BASE_URL` gateway unless you turn the advisor on.

```bash
export CLAUDE_CODE_DISABLE_ADVISOR_TOOL=1
```